**Reading the Questrade MCP Server's Tool Names: Create, Edit and Get**

The Claude marketplace listing for Questrade describes the Questrade MCP server as giving Claude "a natural-language interface to your Questrade brokerage account." By that description, a user can read their portfolio, get live market data, and discuss potential trades, all through conversation. The server's tools are the named operations behind that interface, and four families of them can be compared by the verb that starts each name.

| Family | Create | Edit | Get |
|---|---|---|---|
| Watchlist | `create_watchlist` | `edit_watchlist` | `get_watchlist` |
| Custom index | `create_custom_index` | `edit_custom_index` | `get_custom_index` |
| Flow | `create_flow` | none listed | `get_flow`, `get_flow_history` |
| Instruction | `create_order_instruction`, `create_option_instruction` | none listed | `get_instruction` |

Each family has three tools, but the verbs are distributed differently. Watchlists and custom indexes follow the same pattern, with one create tool, one edit tool and one get tool apiece. These two families hold the only tools on the Questrade server whose names begin with `edit_`.

Flows break that pattern. The flow family has a single create tool and two get tools, one of which, `get_flow_history`, is named for history.

Instructions are weighted the other way. There are two create tools, `create_order_instruction` for orders and `create_option_instruction` for options, and a single `get_instruction` tool whose name mentions neither orders nor options. Across the four families, that makes five tools that start with `create_`, two that start with `edit_`, and five that start with `get_`.